`claude-opus-4-8`, like every Claude model ID, stands for a pinned version of a model. Send that ID in an API request today and again months later, and the same underlying model handles both requests, because the model stays constant for the lifetime of the ID. The guarantee has a boundary. It applies to model IDs, and it does not apply to the convenience aliases that the Claude API accepts for some earlier models, such as the alias `claude-haiku-4-5`.